**Q: I noticed `/create-docker-mcp-tunnel` signs the server cert with `-extfile`. My guess is that `-copy_extensions` was avoided because older OpenSSL doesn't have it. Is that the reason?**

That's right. `-copy_extensions` exists only in OpenSSL 3.0+, so the mcp-tunnels plugin's command uses `-extfile` to keep working on OpenSSL 1.1.x. The flag does a second job as well: the extension file it points to adds the `AuthorityKeyIdentifier` that mcp-proxy, Anthropic's proxy in the MCP tunnel stack, requires.

The signing command reads the extensions from `data/tls.ext`:

```bash
openssl x509 -req -in /tmp/server.csr \
  -CA data/ca.crt -CAkey data/ca.key -CAcreateserial \
  -out data/tls.crt -days 90 -extfile data/tls.ext
```